**From an HTTP request to a verified Managed Agents event**

Your Go server has received a webhook from Claude Managed Agents and holds two things: the body in its raw form and the request's headers. Before acting on it, the server needs the signature verified and the payload parsed, and afterwards it needs to know which kind of event arrived. The kind is read from `event.Data.Type`, the value to switch on. Verification, which uses `ANTHROPIC_WEBHOOK_SIGNING_KEY`, and parsing both come from one method in the beta namespace of the Anthropic Go SDK, `Webhooks.Unwrap`:

```go
event, err := client.Beta.Webhooks.Unwrap(rawBody, r.Header)
```